A product manager runs an agent that drafts specs, where there is rarely one right answer. She is considering asking everyone in the company to rate its drafts so that it has plenty of feedback to learn from.

The Warp team, which builds self-improving agents on the Claude Platform, advises otherwise for domains that are not verifiable. First, lean on deterministic evals against golden outputs, meaning known-good reference results, wherever those exist. Where human feedback has to be used, restrict it to domain experts; in Warp's words, "don't open the floodgates." Warp's broader view is that feedback quality outranks volume, because a binary thumbs up or down doesn't say why, while detailed comments from a senior engineer can carry knowledge the agent could not get elsewhere. Warp adds that a larger corpus of quality signal still helps.